Two risks explain why one kind of isolation is considered insufficient for a sandbox. If the network is left unisolated, a process could escape and obtain unrestricted network access. If files are left unisolated, a compromised process could exfiltrate sensitive files such as SSH keys. From these risks Anthropic Sandbox Runtime (`srt`) concludes that both filesystem and network isolation are required, an approach it names the dual isolation model.